A leaked credential does less damage if it expires soon, and that reasoning shapes how a Claude Console organization treats its riskiest Admin API requests. Three kinds of effect mark those requests: altering access, lowering the organization's protections, and moving its data. The default credential for them is a short-lived access token with the `org:admin` scope, while API keys are refused unless an admin turns on an exception. Requests in this group are called sensitive actions.